**Rollout note: what connection mode changes for Claude for M365**

A team deploying the Claude for M365 add-ins has two variables to think about: which app people use and how they connect. For connectors (links to external tools that add context) and Skills (reusable task recipes), only the second one changes how the features are supplied.

**The app.** Connectors and Skills work the same way in Claude for Excel, Claude for PowerPoint, Claude for Word, and Claude for Outlook, so one set of instructions covers all four.

**Direct sign-in with a Claude account.** Both features are enabled in Claude settings. A Skill that a user enables there is available across all the add-ins. Custom connectors are an option, with a warning attached: they can introduce security risks. Whoever plans to enable one should first review the support article "Get started with custom connectors using remote MCP," which covers what to consider.

**Third-party platform.** This mode covers platforms such as Amazon Bedrock, Google Cloud Vertex AI, Microsoft Foundry, or an LLM gateway. Here the admin configures MCP servers, and those servers are the connectors. Skills from a user's Claude settings don't carry over to this mode. Users still have built-in skills, skills the admin provides, and skills they upload themselves.

The guide "Use Claude for M365 with third-party platforms" has a feature comparison that gives the current status by connection mode.